A fourth-grade teacher has just finished two days on comparing fractions and wants to know, before Monday, which ideas her students hold and what to do about each. Anthropic's `k12-check-for-understanding` skill, published in the GitHub repository anthropics/k12-teacher-skills, is built for that moment. It creates a Check for Understanding (CFU) for a math topic or standard that a teacher is about to teach or has just taught.

The CFU has two parts. The first is a set of 1–3 targeted formative items. Their distractors, the wrong answer choices, come from documented student misconceptions, so a student's pick says something about how that student is reasoning. The second part is a teacher guide that routes each likely response to a specific next instructional step. With both, the teacher can read a response and find the matching move in the guide.